From 19.7% to 41.2%: a small Claude model more than doubled its score in an Anthropic test once it could ask a larger model for guidance. The test had 1,266 problems, each attempted once, with web search and web fetch tools and with thinking off. Anthropic reported the numbers on April 9, 2026 to show that its advisor strategy also works with Haiku as the model that executes the task. The lower figure belongs to Haiku 4.5 alone on BrowseComp, and the higher one to Haiku 4.5 advised by Opus 4.6.